**Audit worksheet: which ports do these allowlist entries open?**

An operator of a self-hosted Claude Managed Agents server submits four entries from two allowlists. `egress.allowed_hostnames` holds the exact public hostnames that sandboxes can reach through the egress gateway. `mcp.allowed_hostnames` holds the exact hostnames of MCP servers that the Managed Agents server can connect to.

| Entry | List | Ports allowed |
| --- | --- | --- |
| `api.example.com` | `egress.allowed_hostnames` | 443 for `https`, 80 for `http` |
| `reports.example.com:8443` | `egress.allowed_hostnames` | 8443 only |
| `search.example.com` | `mcp.allowed_hostnames` | Every port |
| `wiki.example.com:9000` | `mcp.allowed_hostnames` | 9000 only |

**Finding 1.** The first and third rows look alike and aren't. A host with no port is limited to two ports in the egress list and is open on all of them in the MCP list.

**Finding 2.** To narrow `search.example.com`, replace the bare entry with one `host:port` entry per port, such as `search.example.com:443` and `search.example.com:8443`. The bare entry has to be deleted. A host that appears in both forms keeps the server from starting.

**Finding 3.** The operator reports that `wiki.example.com` resolves to a private address. It therefore also belongs in `mcp.private_hostnames`, which names the hosts from `mcp.allowed_hostnames` that can resolve to such an address. That setting is file only, so it goes in `compose.config.yaml` on Docker Compose or in the Helm chart's `server.config` value on Kubernetes.

**Finding 4.** A second deployment leaves `mcp.allowed_hostnames` unset. This isn't an open door: the setting has no default, and without it the server connects to no MCP server at all.